**`data_request:read:download:admin`**

`data_request:read:download:admin` is a granular OAuth scope that covers two Zoom Data Requests endpoints, according to the scopes reference in the partner-built Zoom plugin in Anthropic's knowledge-work-plugins repository. One endpoint is Get download link for data access request file. The other is List downloadable files for export data request. Like the rest of the Data Requests scopes in that reference, it is listed only with the `:admin` suffix.